**Q: I run long agent loops on Claude Opus 4.7. Can I tell the model roughly how many tokens it has for the whole job, so it wraps up properly?**

Task budgets do this. They launched in beta on Claude Opus 4.7 on April 16, 2026, and you enable them by including the `task-budgets-2026-03-13` beta header in your requests.

A task budget is a token allowance for a full agentic loop, covering thinking, tool calls, tool results, and output. Claude Opus 4.7 sees a running countdown and uses it to prioritize work and to finish gracefully as the budget is consumed.

Note that the budget is advisory: it guides how the model paces itself. Claude Opus 4.8 gained task budget support on May 28, 2026.